Recording consent is accepted without asking anyone in the partner-built Zoom plugin's Windows cloud recording example, part of Anthropic's `knowledge-work-plugins` repository, though the example remarks that in production you may want to prompt the user. The automatic acceptance is a `handler->accept()` call, made only if `handler` is not null. That argument is delivered alongside the Zoom Video SDK recording status:

```cpp
void OnRecordingStatus(RecordingStatus status,
                       IZoomVideoSDKRecordingConsentHandler* handler);
```

As the declaration shows, the consent object's type is `IZoomVideoSDKRecordingConsentHandler`.